The bundle requirement for a Claude Tag channel rule's environment is simple: the rule, which attaches access bundles to Slack channels by name pattern, must hold one bundle or more before a self-hosted environment can be chosen on it. The environment depends on that bundle staying. If the last bundle is removed, from whichever page you remove it, or if the rule is deleted, the environment is removed too. When replacing one bundle with another, attach the replacement before removing the old one.